**Evals for prompts**

An eval is a test that measures Claude's replies against goals you set. Use one on Claude Platform to test a prompt on many more messages than you can cover with a few manual checks. Sending a prompt a few times and reading the replies is a good start, and an eval extends the testing from there. The Introduction to evals course on Claude Academy shows how to do it.